Job seekers who want a no-cost job search tool for Claude, with their information held in plain files that belong to them, can find one in the Claude marketplace on claude.com. Both points, the free price and the user-owned plain files, are claims made in the plugin's own listing. The plugin is called Recruiter BFF, and it also goes by the short name RBFF.